Agents got no structured reason when their network request was denied on NVIDIA OpenShell 0.1.2 with the docker driver, according to the openshell-policy project in Anthropic's claude-quickstarts repository. The documented behavior, from OpenShell's logging docs, is that the HTTP CONNECT proxy replies to a denial with a 403 and a JSON body that a client can read. What happened instead, for a sandbox connection lacking any allowing rule, was an instant refusal reported as `curl: (7) Failed to connect`. The supervisor's log marked it `DENIED … [reason:transparent_tcp_policy_denied]`.